# Where a Claude Tag channel setting comes from

The Anthropic Terraform provider, which is public beta software, includes a resource named `anthropic_beta_claude_tag_slack_channel`. It represents a Slack channel set up for Claude Tag. Its `settings` block holds values such as `enabled` (whether Claude is on), `environment_id` (the environment Claude's sessions run in) and `guest_policy` (what Claude does in a channel while a Slack guest is in it). A setting that is cleared is inherited, so the resource also has a read-only `sources` block that reports the settings level each value comes from.

The attributes `sources.enabled`, `sources.environment_id` and `sources.guest_policy` all have the same shape. Each lists six read-only nested levels:

1. `default`
2. `slack_channel`
3. `slack_default`
4. `slack_grid_channel`
5. `slack_parent_channel`
6. `slack_workspace`

These levels fall into two groups. The `default` and `slack_default` levels are nested objects for which the provider's reference documents no attributes. The other four, which are the channel, grid channel, parent channel and workspace levels, carry identifiers.

The workspace level shows the simple pattern. At `sources.enabled.slack_workspace` or `sources.environment_id.slack_workspace`, a read-only String named `slack_workspace_id` gives the workspace's identifier, and that value starts with `slws_`.

One level is nested more deeply than the rest. Under each of the three attributes, `slack_grid_channel` holds a read-only nested attribute called `slack` in place of a plain string. The reference describes it as "Slack's own identifiers for the channel under that other workspace." Reaching those identifiers takes one more step in the path, as in `sources.guest_policy.slack_grid_channel.slack`.